**Is Anthropic's eligibility list the only way a customer of ours can qualify for ZDR on Claude?**

No, there are two routes, and both rest on the same precondition. The end customer, meaning the company that you serve through your platform, must have a direct agreement with you. Given that agreement, it is eligible for zero data retention (ZDR) if it appears on Anthropic's eligibility list, or if it meets criteria that Anthropic approved in writing.

Criteria that your team wrote but Anthropic hasn't approved in writing don't count. A customer who lacks the direct agreement, or who is neither on the list nor within approved criteria, isn't eligible, and you must not start serving that customer with ZDR.